A retry loop gains nothing when the Claude Compliance API refuses a transcript page for its size. The refusal is an HTTP 400 with `error.type` set to `invalid_request_error`, and it means that this page of the session's transcript is too large to read. Repeating the request unchanged will not fix it, so a client should stop resending as soon as it finds `transcript_page_read_limit_exceeded` in the response's `error.details.error_code` field.